**I've got `agent`, `environment` and `store` objects in my Python script. What's the call that ties them together so my Claude Managed Agent can remember user preferences?**

Create the session and list the memory store, a public-beta collection of text files that persists across sessions, as one of its resources:

```python
session = client.beta.sessions.create(
    agent=agent.id,
    environment_id=environment.id,
    resources=[
        {
            "type": "memory_store",
            "memory_store_id": store.id,
            "access": "read_write",
            "instructions": "User preferences and project context. Check before starting any task.",
        }
    ],
)
```

With `"read_write"`, which is also the default, the agent can save new preferences; `"read_only"` is the alternative. The `instructions` string tells the agent how to use the store in this session. Attach the store here, since it can't be added after creation. Never let credentials, API keys or tokens be written to it, because memories are replayed into later sessions.